One team may use Gmail and Slack while another uses Outlook and Teams, and each CRM has its own stages and fields. Anthropic handles this by having skills read those stages and fields from the CRM itself rather than presuming a single vendor's layout, and by making them work identically on either email provider and either chat tool. There is no settings file to write, and anything a skill cannot locate prompts a single question. This design belongs to version 2.0 of the Sales plugin in anthropics/knowledge-work-plugins.